While prototyping a wedding-planning helper, a developer tried ideas by chatting with Claude Fable 5.2 on claude.ai. Curious about what standing instructions the model has there, the developer spent an evening coaxing it to reveal them and pasting fragments into a notes file, unsure whether any of it was accurate.

Anthropic publishes that text. The system prompt that Claude Fable 5.2 uses on claude.ai and the Claude apps appears in the system prompts part of the Claude Platform release notes, at https://platform.claude.com/docs/en/release-notes/system-prompts/claude-fable-5-2. It is described as the prompt for claude.ai and the Claude apps specifically. The developer can read the published version directly, throw away the reconstructed fragments, and use it as a reference while writing the helper's own instructions for `claude-fable-5-2`.